An organization that has outgrown the Scale tier's Claude API limits starts from the Claude Console's Rate limits page, platform.claude.com/spending/rate-limits, where it can contact sales. Users of Claude Platform on AWS or Claude Models on Google Cloud (Anthropic managed) should instead look there for **Request higher limits** and use it if they see it. Limits above Scale fall under the Custom tier.